`--permission-prompts none` is a Claude Code CLI flag for runs where nobody is available to answer permission prompts, such as a scheduled job. You add it to a non-interactive `claude -p` command. The following example pairs it with auto mode, in which a classifier reviews most actions instead of you, to run an unattended task:

```bash
claude -p "Update the dependency pins and run the tests" --permission-mode auto --permission-prompts none
```